**Q: What order do the parts of the teacher guide come in?**

In Anthropic's `k12-check-for-understanding` skill, the teacher-facing template opens with a heading, `CFU: [Topic/Concept] — Teacher Guide`. A meta block follows, listing details such as the standard and grade. Next come two callouts: one labeled "Focus" and one labeled "Progression & coherence context".

After the callouts, each item of the check appears in turn, followed by its own "Correct answer & interpretation guide". The guide ends with a single box titled "What to look for across responses", which comes after the last item and addresses patterns across students' answers.